`claude_code_version` is an optional string on the response that `initializationResult()` returns in the TypeScript Agent SDK. It gives the Claude Code version of the process that runs the session's turns. The `SDKSystemMessage` init message carries the same value, so this field lets an app read the CLI version before the first turn. It needs Agent SDK v0.3.296 or later, which bundles Claude Code v2.1.296. When the field is `undefined` and `pathToClaudeCodeExecutable` is set, point that option at Claude Code v2.1.296 or later.

```typescript
claude_code_version?: string;
```